An engineer building a chat app's message queue assumes that if the lead agent runs on one model, every helper it calls must run on that model too. In Claude Managed Agents (beta) that restriction doesn't exist. A multiagent session runs each agent in its own thread, and the thread takes its model from that agent's own config. One engineering-team pattern puts the lead, which makes design decisions and writes the final summary, on `claude-opus-5-6`, and puts the concurrency reviewer and the test writer on `claude-sonnet-5-6`. Set `model` in each Python call (prompts, tools and roster omitted here):

```python
reviewer = client.beta.agents.create(name="Concurrency reviewer", model="claude-sonnet-5-6")
test_writer = client.beta.agents.create(name="Test writer", model="claude-sonnet-5-6")
lead = client.beta.agents.create(name="Engineering lead", model="claude-opus-5-6")
```

The lead's `multiagent` roster then lists the specialists by `reviewer.id` and `test_writer.id`.